Creating or linking an account is the last thing a back end does in a Claude login, and it waits on a validation that includes the `nonce` generated when the user clicked the button. The object being validated came from `auth.claude.com`, in reply to the authorization code and the code verifier (the random PKCE value kept out of the authorization URL). That reply is the ID token. In Sign in with Claude, currently a Claude Platform beta, the order is exchange (Step 3), validate (Step 4), then create or link (Step 5).